**Q: Moving from the Messages API to Claude Managed Agents. Should the MCP server's token go into the agent definition next to the server?**

No. Managed Agents separates the two. The Model Context Protocol (MCP) servers are declared on the agent, while credentials arrive per session: each session references a vault that supplies them. Secrets therefore stay out of the agent definition.

That differs from what you're used to in the Messages API, where every request includes `mcp_servers` with a matching `mcp_toolset` in `tools`, and you pass an OAuth access token yourself as `authorization_token`. MCP connector support in Managed Agents is in beta for all models on the Claude API, Claude Platform on AWS, and Claude Models on Google Cloud (Anthropic managed).